**Recovering when a skill changed after listing**

*A server updated one of its skills after my host listed them, and now the digests fail. What do I call to get back on track? And does the user's earlier approval still count?*

SEP-2640, the MCP Skills Extension proposal (created 2026-04-23, status Final), has you call `skills/get` for that skill, or `skills/list` to refresh the whole catalog:

```json
{
  "jsonrpc": "2.0",
  "id": 5,
  "method": "skills/get",
  "params": {
    "uri": "skill://pdf-processing/SKILL.md"
  }
}
```

Proceed from the current `resources` set in the returned entry, which lists the skill's files with their digests. The earlier approval does not survive if it was content-bound, meaning tied to the skill's `resources` set. The refreshed set is different, so that approval is revoked.